**I've got a Word file that already exists and needs changes. What tool does the docx skill point Claude to, and what if the edit is too unusual for the built-in methods?**

For editing an existing Word document, the docx skill tells Claude to use the Document library, a Python library for manipulating OOXML, the XML inside the file. The skill, which Anthropic presents as a real-world example in its November 19, 2025 guide "How to create Skills," says the library automatically handles infrastructure setup and provides methods for document manipulation. For complex scenarios, Claude can access the underlying DOM directly through the library. Creating a document from scratch uses a different tool, docx-js.